**Briefing: PPC & Paid Media Skills - Automations.app**

*What it is.* PPC & Paid Media Skills - Automations.app is a plugin listed in the Claude marketplace. It is made by Automations.app and packages 12 agent skills for PPC (pay-per-click advertising) and paid media. According to its listing, the 12 skills cover nine areas of work:

- paid search
- paid social
- media buying
- budget forecasting
- campaign QA
- creative testing
- conversion measurement
- attribution
- cross-channel optimization

*How it is classified.* The marketplace files the plugin under two categories, Marketing and APIs. Its developer tier is Verified. That label concerns the maker: Verified plugins come from developers whose identity Anthropic has verified.

*A skill for planning.* One of the 12 skills, `ppc-channel-strategy`, plans PPC and paid media across three kinds of advertising: paid search, paid social, and retargeting. The listing names the moments it is meant for, which are selecting channels, selecting funnel roles, and selecting first tests.

*A skill for transferring work.* Another skill, `ppc-agency-handoff`, prepares a PPC handoff. The handoff can be an agency one or an in-house one. The listing says that it is prepared with four elements: permission, ownership, quality controls and decision history.

These two skills address different situations. The channel strategy skill applies when a team is choosing where to advertise and what to test first, and the handoff skill applies when PPC work is being passed to someone else.